Three Claude models share the work in a playlist-curation chat, and the developer wants to know whether all of them must use one system prompt and one tool list.

The rule on the Claude API applies to pairs. A model that reads another model's `thinking` block can also run the prefix check on it, which tests that the conversation before the block, `system` and `tools` included, is unchanged. To keep thinking valid across a switch, send the same `system` and `tools` to any two models where one checks the other's blocks. Claude Sonnet 5.5 and Claude Opus 5.5 are such a pair: on 2026-12-16, in `"error"` mode, separate prompts produced a 400 on Sonnet 5.5's block.

Any other model in the route can keep its own `system` and `tools`, provided that they stay unchanged across that model's turns.